`Setup` is a Claude Code hook event intended for one-time preparation in CI or scripts. It fires when Claude Code is started with `--init-only`, and it also fires when Claude Code is started with `--init` or `--maintenance` in `-p` mode. A hook, meaning a user-defined handler that Claude Code executes automatically, attached to `Setup` runs under those startup flags.